For someone who needs a lawyer and has no regular access to one, the fastest place to start is a professional regulator's referral service, and many offer a free or low-cost first consultation. In the US that means the state bar; in England & Wales, the SRA or Bar Standards Board; in Scotland, Northern Ireland, Ireland, Canada or Australia, the Law Society; elsewhere, the local equivalent. This guidance is what the `cold-start-interview` skill of Anthropic's product-legal plugin, in anthropics/claude-for-legal, gives to such non-lawyer users.